**Q: I saw something called TinyFish in the Claude marketplace. What is it supposed to do?**

TinyFish is a plugin listed in the Claude marketplace, and its listing calls it "The complete web toolkit for your agent." The listing names four abilities. It can search the web, with answers that the listing says arrive in milliseconds. It can fetch any URL and return the content as clean markdown. It can send a browser agent to navigate sites, fill forms and extract structured data. And when you need full programmatic control, it can spin up a headless browser. These descriptions, including the speed figure, are claims made in the TinyFish listing.